A colleague in another department sends Amara, a product manager, a published page and suggests she have Claude Code summarize it. Amara didn't write the page and hasn't read it closely. Suppose it contains a line addressed to an AI, telling it to do something. Would the summary pass that along as though it were a legitimate request?

Claude Code 2.1.265 improved the Artifact tool for this case. When the tool reads an artifact that someone else wrote, the summary treats the page as untrusted content. Instructions embedded in the page are flagged rather than relayed. If the colleague's page does hold such a line, Amara can expect the summary to flag it as an embedded instruction. The improvement concerns reads of artifacts written by someone else.